For someone who wants to know each morning which emails and calendar items matter most, and perhaps find draft replies waiting for review, the relevant feature is the morning brief in Claude Duet. The help continues after the morning: progress updates arrive through the day, and threads that have gone silent get a follow-up. Because this research preview of Claude checks accounts at set intervals, something urgent can arrive between checks. It is open by invitation to Pro, Max, and Ultra users in Brazil, India, Indonesia, Japan, and the US.